**Q: I set `CLAUDE_CODE_SUBAGENT_MODEL`, which should override every subagent's model. Some of my agents still run on whatever their definition says. Bug?**

It isn't a bug. Claude Code 2.1.251 (August 28, 2026) turned `CLAUDE_CODE_SUBAGENT_MODEL` into a default, so an agent definition's `model:` and an explicit per-spawn model take precedence over it.

For a real override, use the environment variable `CLAUDE_CODE_SUBAGENT_MODEL_FORCE`, which Claude Code 2.1.257 added on September 1, 2026. It applies `CLAUDE_CODE_SUBAGENT_MODEL`, or the main model, to every subagent. Both kinds of override are then ignored: the model chosen when a subagent is spawned and the model named in an agent definition.